**What's the lesson breakdown for "AI Fluency for small businesses"?**

The Claude Academy course has five parts:

1. Introduction and AI Fluency framework (2 lessons)
2. How AI works (1 lesson)
3. The Description-Discernment loop (1 lesson)
4. The Delegation-Diligence loop (1 lesson)
5. Putting it all together (2 lessons)

The two loops take their names from the 4D Framework's competencies: Delegation, Description, Discernment, and Diligence. In the introduction you learn those four competencies and articulate your values, goals, and constraints, so that your future AI interactions start from the right context.